**Four selections and a label for a Claude key**

A new Google Cloud KMS key for Claude's customer-managed encryption keys (CMEK) needs a name and these choices:

* **Protection level:** HSM
* **Key material:** Generated key
* **Purpose:** Symmetric encrypt/decrypt
* **Algorithm:** Google symmetric key

It also needs a label whose key is `anthropic-org-<ORGANIZATION_UUID>` (the Anthropic organization ID, lowercase) and whose value is `true`, added through **Additional settings** and then **Add label**. Click **Create** once the label is in. In the Google Cloud console, all of this starts on the Key management page: open a key ring or create one, then click **Create key**.